**Q: We turned on SCIM directory sync for Claude Enterprise. How do our identity provider groups behave once they come over, and can I force a refresh?**

With SCIM directory sync on, groups from your identity provider flow into Claude automatically and are marked with a sync indicator in the groups list. To refresh them on demand, click the "SCIM Sync" button beside "Add group" in Organization settings > Groups. Synced groups accept custom role assignments and spend limits exactly as manually created groups do. They differ in what you can edit: Claude doesn't let you rename or delete a synced group, and you manage its members in your identity provider.